**Q: I run a small shop on Stripe. Does hooking Stripe up to Claude Duet mean it can also pay for things for me?**

No, those are two different integrations. Claude Duet, the research preview of Claude that you message like a person, works with three partner services. The Stripe connector lets it look through your Stripe account for unpaid invoices and write reminder emails that you then approve. Paying for purchases goes through a wallet instead: either Link, which is Stripe's digital wallet, or Shop Pay, which is Shopify's wallet. Both wallets pay only for purchases you approve. Although Link comes from Stripe, the Stripe connector and Link are separate from each other.